**Q: Hey folks! My data-warehouse Agent Skill covers finance, sales and product, and the main file keeps ballooning past 500 lines. Do I have to delete material?**

You can move it rather than cut it. Once the `SKILL.md` body exceeds 500 lines, split the content into separate files using progressive disclosure, meaning that Claude loads a file only when the task calls for it. A layout by domain suits your case:

```
bigquery-skill/
  SKILL.md
  reference/
    finance.md
    sales.md
    product.md
```

`SKILL.md` becomes an overview that points to the reference files. For a revenue question, Claude reads `reference/finance.md`, while the other two files consume no context tokens until they are needed. Keep file references one level deep: link each file directly from `SKILL.md`, not through a chain of files that point to one another.